**Decision guide: a Claude Tag thread in Slack fails again after a retry**

Mentioning `@Claude` in the same thread is the usual retry in Claude Tag. When the failure repeats, the next move depends on what you see.

**A disconnect message returns after your mention.** A disconnect means the machine running the thread's session stopped partway through a turn. Its return shows that the problem hasn't cleared yet. Give it a few minutes, then mention Claude in the thread again.

**"Something went wrong and I couldn't finish this turn. Mention me to retry." shows up on every attempt.** This is the catch-all for a turn that stopped mid-task with an error matching no more specific message, so the cause varies. A mention picks up where the turn stopped. If the message repeats on every retry, give feedback from the thread where it happened. "The API rejected the request as invalid, so I couldn't finish this turn. Mention me to retry." behaves the same way. "Something went wrong starting a session. Try again in a moment." means that the session never started, though the retry is identical.

**The thread is old, fails the same way each time, and new threads work.** A thread holds on to the skills, plugins and custom instructions it began with, so one created weeks ago can drift from your organization's current setup. More retries there usually keep failing. Send this in the thread:

```
@Claude !restart
```

The command archives the stuck session and starts a fresh one with the organization's current configuration, and that session still reads the thread. Alternatively, open a new thread, restate the request and paste a link to the old thread so Claude picks up the context.